**Our company reaches Claude through cloud platforms as well as directly. Is the 2026-10-21 API version only for calls made straight to Anthropic?**

It reaches further than the direct API. Version `2026-10-21`, the latest Claude API version, is available on these platforms:

- the Claude API
- Claude Platform on AWS
- Claude Models on Google Cloud (Anthropic managed)
- Claude Models on Google Cloud (Google managed)
- Microsoft Foundry

Both Google Cloud offerings are included, whether Anthropic or Google manages them. Take care not to confuse Claude Platform on AWS with Amazon Bedrock, which has its own rule: Bedrock offers `2026-10-21` for Claude 4.7 and later models, while earlier Claude models on Bedrock keep their current API version.